In a quiet hospital waiting area, a man wants to murmur a question about his travel plans into his phone, but he is afraid the Claude app will answer out loud for everyone to hear. Dictation in Claude for iOS or Android avoids that. When he taps the microphone icon on the right side of the chat input field, speaks, and taps the arrow icon, his prompt automatically appears as text in the chat window. Claude then responds in text format, so the answer is something he reads on screen. Spoken replies belong to a different feature, voice mode, in which Claude talks back. With dictation, both sides of the exchange end up as written messages in the chat.